Tenants report leaks and broken heaters through a maintenance bot written in Python. Its Anthropic SDK client was built to record prompts and responses in its OpenTelemetry traces. To tag each chat, a developer called `client.with_options(open_telemetry={"conversation_id": "conv_42"})`, and the text disappeared from those calls' records.

`with_options()` returns a copy of the client, and it swaps out the whole `open_telemetry` option without merging. The copy kept only the ID, so the content mode was back at its default, `metadata_only`. Spreading the client's current value first preserves the other settings:

```python
message = client.with_options(
    open_telemetry={**client.open_telemetry, "conversation_id": "conv_42"}
).messages.create(
    model="claude-opus-5-6",
    max_tokens=1024,
    messages=[{"role": "user", "content": "The kitchen tap is dripping"}],
)
```

The SDK writes the ID to `gen_ai.conversation.id` and exports it in both content modes, so it must hold no secrets or personal data.